**No error at setup time, and still untested**

An engineer can add an agent-identity credential to a vault, receive a clean response, and know nothing yet about whether the MCP server will accept the agent. Nothing reached that server during creation. Only a Claude Managed Agents session exercises the connection. This is how credentials of type `wag` (workload authorization grants, in beta) behave, and they can't be checked through the validation endpoint that OAuth credentials use.